Format, length, audience and tone are the four properties of a deliverable that a Claude Cowork prompt should spell out. A request might call for markdown, docx, xlsx or pdf; ask for three bullets, one page or a full brief; and identify the reader as "your manager, an exec, your team." This advice comes from the Claude Cowork Product Guide, where Anthropic puts it under the tip "Be specific about the output."